`.claude/settings.json` is the shared project settings file in Claude Code, and it can carry settings into cloud sessions, which run on a fresh clone of your repository. A cloud session reads this file under one condition: it started with a single repository, and no other repository has been added since. In sessions that meet the condition, a key you commit to the file takes effect. Some sessions load less of it, for example the cloud threads of a project.